**Which Claude models accept a `system` role inside `messages`?**

That feature is called mid-conversation system messages, and it lets you add system instructions partway through a conversation without invalidating the cached prefix. These models support it:

- `claude-fable-5-2`, `claude-fable-5-1`, `claude-fable-5`
- `claude-mythos-5-2`, `claude-mythos-5-1`, `claude-mythos-5`
- `claude-opus-5-6`, `claude-opus-5-5`, `claude-opus-5`, `claude-opus-4-8`
- `claude-sonnet-5-6`, `claude-sonnet-5-5`
- `claude-haiku-5-5`

If your model isn't on the list, you have two options: migrate to a supported model, or put the instruction in the top-level `system` field. Keep in mind that editing that field mid-session invalidates the prompt cache for everything after it.